A real estate broker named Tomas spends his days between showings and rarely has a free moment to open a chat window and type out a request. His complaint about AI tools is that they sit idle until he remembers to ask them something.

Claude Duet, an app from Anthropic, is built around reversing that order. It is meant for busy professionals, and in it Claude works as a proactive agent, which means Claude comes to the user first. Anthropic's claim is that in Claude Duet, Claude knows what needs the user and keeps work moving without constant prompting. For someone in Tomas's position, the relevant difference is who starts the exchange: with Claude Duet, the design puts that first move on Claude's side.